A pricing dashboard for a furniture retailer sends helper agents to study different competitor ranges. Their replies arrive as chatty summaries, and an analyst retypes the numbers into the dashboard by hand.

Anthropic's orchestration mode example on the Claude API shows a cleaner route. An orchestration mode is a session-level switch under which the main model fans work out to parallel subagents through a Workflow tool. In that example, subagents also receive a tool named `report_findings`, so their results come back as structured JSON instead of prose.

The dashboard developer can follow suit by giving each helper a reporting tool of this kind and loading the JSON it delivers. The mode itself is toggled with mid-conversation system messages, which need a supporting model and platform, and a single request can spawn many subagent conversations, multiplying token usage.